**Advisor tool versus the other tools on Google Cloud**

The advisor tool is in beta on Claude Models on Google Cloud (Anthropic managed), the Claude API run by Anthropic and reached through a Google Cloud project. The offering's other tools have no beta label: bash, text editor, code execution, computer use, browser use, memory, tool search, web search, web fetch and custom tools, async tools included. Web search and web fetch each support dynamic filtering. Web domain restrictions are available as well.